**Q: I expect I'll have to create a fresh agent and environment for each webhook provider I try from claude-quickstarts, Modal included. Do I?**

No. The five webhook-started providers share one directory, `managed-agents/self-hosted-sandboxes/webhook-demo/`, so the setup is run once whichever of them you deploy. From that directory, run:

```sh
ant apply .
```

`ant apply` reads the agent from `agents/webhook-demo.md` and the environment from `environments/webhook-demo.yaml`, shows the plan, and creates the demo agent and the self-hosted environment once you approve. It records their IDs in `claude-lock.json`. Afterward, mint an environment key for that environment in the Console, under Environments -> the environment -> Keys. The Modal demo's deployment needs both the environment ID and that key.